**Worked example: comparing two uneven bids**

Suppose a buyer using the supplier-quote-request skill from the Claude for Manufacturing plugin receives two replies to a request for quote. Supplier A sends a spreadsheet in the mandated bid format. Supplier B sends an email giving one lot price and saying nothing about tooling or the quality clauses.

**Reading the bids (Step 11).** Both become supplier bid records in the shape defined in `shared/contracts/supplier-bid.md`, with a source attached to every value. The governing rule is "map, never normalise". Supplier B's lot price is not treated as a unit price, and its silence on the clauses is not counted as acceptance. Because the bid is off-format, every field it did not supply is listed in `fields_missing`, and a restatement is drafted for the buyer to send. The records are saved and shown in the reply as a summary table.

**Building the tables (Step 12).** Each quantity break gets its own table covering unit and extended price, tooling, minimum order quantity (MOQ), lead time, clauses, exceptions and validity, plus a Source column naming each bid's file. Code computes the tables over the bid records, and a figures block goes with them. Supplier B's tooling shows as "not stated", never as zero.

**Delivering the result.** The comparison is saved as `sourcing-output/bid-comparison.html`, the one report this skill saves as a page instead of printing. The recommendation and next-step question come first, then the table with its Readiness column, then the expanded drafts, then the detail. The buyer's reply contains a short summary and the restatement draft in full. If no file can be written, the entire comparison is printed in the reply.

The recommendation gives reasons for and against, and the award remains the buyer's to make.